`fallback-credit-2026-07-01` appears among the valid beta headers for all seven platforms in fallback credit's header requirements:

- Claude API
- Claude Platform on AWS
- Microsoft Foundry
- Amazon Bedrock
- Amazon Bedrock (bedrock-runtime)
- Claude Models on Google Cloud (Anthropic managed)
- Claude Models on Google Cloud (Google managed)

Fallback credit is the Messages API beta in which a refusal returns a token that makes a retry on another model cheaper. The beta goes on the first request and on the retry. Supported models differ from one platform to the next.